Reading a meeting through Zoom's REST API calls for the `meeting:read` scope, a permission held by a Zoom app that authenticates with either OAuth or Server-to-Server OAuth. Receiving that meeting's events takes two more things: event subscriptions configured for meeting events and an endpoint, served over HTTPS, where webhooks are delivered. Together these are the stated prerequisites of the meeting-details-with-events use case in the partner-built Zoom plugin for Claude, hosted in anthropics/knowledge-work-plugins.